A project created in claude.ai and then left untouched still has an ID, and so does a deleted classic project (one outside the new projects experience). To retrieve either, use the listing that returns every project regardless of use. It needs the Compliance API turned on and a key with `read:compliance_user_data`. That scope exposes every chat, file, and project in the organization, so it belongs on a separate key from the one that sets project tags, a beta feature. The listing is the Compliance API's List projects, and the value to read is `id`.